**Does a customer have to approve again after their Admin resigns?**

No new approval is needed when the employee who authorized an app leaves the company. The link was never tied to that individual, because it attaches to the customer's whole Claude organization. Remaining colleagues who hold the Admin or Billing role can look after it by opening `https://platform.claude.com/keys/linked-platforms` in their Claude Console. That page, Linked platforms, is where customers manage connections made through Linked billing, a beta feature of Claude Platform.